A customer calls a service representative to ask what has left the dock against an order, and afterward she wonders which records the plant's assistant would consult for that kind of question. In the Claude for Manufacturing plugin, a plant on Infor M3 has its sales orders read with `OIS100MI_SearchHead_LimitedOutput`, the equivalent of NetSuite's `salesorder`. That call supplies fields such as `OrderNumber`, `CustomerNumber`, `OrderDate` and `RequestedDeliveryDateAtDestination`. Shipped lines, which NetSuite holds in `itemfulfillment`, come from two M3 calls: `MWS411MI_LstDelLnByOrd` and `DRS100MI_LstShipment`. Between them the plugin uses `DeliveryNumber`, `OrderLineNumber`, `ItemNumber` and `TransactionQuantity`, plus the shipment's `DepartureDate` and `HighestShipmentStatus`.